**Can we fix our policy engine the week after upgrading to 0.20.0?**

*Our maintenance window is short. We run self-hosted Claude Managed Agents with an in-house policy engine instead of the built-in roles. I'd like to upgrade the servers to 0.20.0 now and tidy the rules afterwards. If a rule is stale, people just get blocked until we fix it, right?*

No, a stale rule can let people in. Release 0.20.0 renamed some of the actions that your rules allow or deny and split others into narrower actions. A rule that denies an old action name doesn't deny the new name, so old rules can grant more access than you intend, and they do it silently. Reverse your order: update the authorization service first, and upgrade the servers after that.